# Briefing: The artifact-state Block on PR-Driven project-artifact Pages

**What it is.** A status page made by Anthropic's project-artifact plugin can be refreshed in a later session. The page's `artifact-state` JSON is what lets a refresh say what changed. In a project whose workstreams are pull requests (PRs), the block's `workstreams` array contains one entry for each PR, in this shape:

```
{"repo", "number", "workstream", "draft", "ci", "unresolved", "state"}
```

**Why the keys are fixed.** The plugin's skill asks Claude to keep exactly these seven keys so that one render diffs cleanly against the next. They are enough for the following refresh to report which PRs merged, which are new, where CI flipped and how review threads moved, all without re-reading the earlier prose.

**Where current values come from.** PR state is pulled live every time. The project's config names the repos, the author and the branch prefix to query. When the page is built for the first time and there is no config, the defaults are the current working directory's repo, the current `gh` user, and the prefix really in use on the project's branches; all three are then written to the config.

**Counting review threads.** The skill allows only GraphQL for the number of unresolved threads. Claude counts `isResolved: false` in `repository.pullRequest.reviewThreads(first:100){nodes{isResolved}}`. REST gives a wrong number, the skill explains, since a thread keeps its top-level comments after it is resolved.

**Escaping.** Branch names and PR titles, and any values derived from them, are handled as untrusted markup. Inside the JSON, the character `<` becomes `\u003c`. In the cells that readers see, the same values are entity-encoded.